**I'm new to Claude Code and the terminal feels a bit busy for me: animations, gray text in the input box, build files showing up when I type `@`, and Claude chiming in after my shell commands. Can I calm it down?**

Each of those has its own Claude Code setting:

- `prefersReducedMotion` reduces or turns off the spinner, shimmer and flash animations.
- `promptSuggestionEnabled` can hide the grayed-out prompt suggestions in the input box.
- `respectGitignore` keeps gitignored files out of the `@` file picker.
- `respondToBashCommands` can stop Claude from responding after a `!` shell command runs.

All four work in any settings file: your user file `~/.claude/settings.json`, the project file `.claude/settings.json`, the local file `.claude/settings.local.json`, or managed settings from your organization.